A data engineer spent two days on a pipeline fix, asked for a deep bug check, and was told there was nothing to look at. He had committed the work on a feature branch and then switched back to the default branch.

Ultrareview, Claude Code's research preview cloud code review, examines the diff against a base, which is the default branch unless another is passed. When that diff is empty, it refuses and names the branch or commit it compared against and the case that applies. Examples include being on the base branch with nothing uncommitted, or being on a branch whose commits are all in the base already.

The refusal suggests a way out for that case, such as switching to the branch with the work, staging or committing local edits, or passing a different base:

```text
/code-review ultra develop
```

Here, he switches to his feature branch and reruns `/code-review ultra`.